Getting Messages API code ready for append-only conversations on Claude Opus 5.6 starts with locating every edit to earlier turns and swapping it for an append-only pattern. Next, make sure all thinking blocks return to the positions they came in, and pin the tool lists of MCP connector servers, a beta feature. Finish by catching missed edits with the prefix check test, run on Claude Opus 5.6 itself. A team on Claude Opus 5.5 may test there first, but MCP tool lists and progress updates (`thinking` blocks holding text between tool calls) aren't covered by it.